While testing a price change, an integrator for a shoe store sees the assistant go quiet, and later sees the same pause when no price is involved. In the Managed Agents merchant agent of the anthropics/commerce-agents repository, a `session.status_idle` event with `stop_reason: requires_action` means that an `always_ask` tool, one that needs confirmation before it runs, is waiting.

For `apply_change`, the change is already shown on a preview card. The operator's answer on that card becomes the portal's `user.tool_confirmation`, and the MCP server applies the change when the confirmation arrives. The second pause comes from `save_memory`, which stops the session in the same way. Because both tools produce the same event, the portal has to dispatch on the tool name rather than treat every pause as a change approval.